**Empty `data` when listing a telemetry destination's workspaces. Bug?**

*I called `GET /v1/organizations/telemetry_destinations/{destination_id}/workspaces` and got nothing back. The destination's `workspaces.type` is `all`, so I expected to see every workspace we have.*

That is the expected result. The Claude API's List Telemetry Destination Workspaces endpoint, one of the beta organization endpoints, returns the entries on a destination's workspace list. A telemetry destination whose `workspaces.type` is `all` doesn't have such a list, so the endpoint has nothing to return and gives you an empty page. It does not expand `all` into individual workspace entries. When you get an empty `data` array from this call, check the destination's `workspaces.type` before concluding that something is broken.